A junior developer at a language school has just opened a Zoom portal page showing four similar-looking strings. He needs to decide which can appear in the school's web page and which must stay out of it.

The get-started guide in the Zoom plugin for Claude lists the four credentials that come with Zoom Cobrowse SDK setup:

| Credential | Type | Purpose |
|---|---|---|
| SDK Key | Public | Used in the CDN URL and the JWT `app_key` claim |
| SDK Secret | Private | Used to sign JWTs (server-side only) |
| API Key | Private | REST API authentication (optional) |
| API Secret | Private | REST API authentication (optional) |

Only the SDK Key is public, and it goes into the URL that loads the SDK in the browser. The SDK Secret signs the JSON Web Tokens (JWTs) that customers and agents authenticate with, so it stays on the server. The API pair is for optional REST API authentication.